**Could Claude Fable 5.1 or Claude Opus 5 take over a Claude Haiku 5.5 session and keep its reasoning? They're bigger models.**

Size isn't the criterion, and neither of them can. Six other models read Claude Haiku 5.5's `thinking` blocks: Claude Opus 5.5, Claude Sonnet 5.5, Claude Opus 5.6, Claude Sonnet 5.6, Claude Fable 5.2 and Claude Mythos 5.2. They do so on every platform that offers both models.

Sending the session to any other model, Claude Fable 5.1 and Claude Opus 5 included, loses the Haiku 5.5 reasoning for that request. The call itself doesn't fail: it returns 200 and the blocks are dropped with reason `model_binding_mismatch`. To escalate with the reasoning intact, choose one of the six.